**I'm a biologist, fairly new to deep learning tools, and I don't have weeks to spend in manuals. Is Claude's scVI-Tools skill aimed at someone like me?**

Yes, provided your data is single-cell data. The scVI-Tools skill bundle for Claude was designed for scientists who analyze single-cell data, including spatial, epigenetic and scRNA data, and who want to use the deep learning methods from scvi-tools without reading through extensive documentation first. It is a single skill, and for each scvi-tools model it covers, it offers step-by-step workflows, parameter tuning guidance and troubleshooting. A scientist with a spatial or epigenetic dataset is as much the intended user as one with scRNA data.